`LastActivityDate` is a Salesforce Opportunity field set by completed Tasks and Events. On a record that has never had any activity logged, it is null. The `crm-autopilot` skill in Anthropic's small-business plugin reads it for stale-deal detection, and it tells Claude to treat a null value as the quietest deal rather than as "no data".